Before a Zoom Doc can be created with the `create_file_with_content` tool on the Zoom Docs MCP server (`zoom-docs-mcp`), a particular scope has to be in place. The partner-built Zoom plugin for Claude, published in the anthropics/knowledge-work-plugins repository, spells out this requirement in the "Create a Zoom Doc" example of its zoom-mcp skill. The required scope given there is `docs:write:import`.